When a user already knows what markup a PDF needs and says so, for instance "stamp CONFIDENTIAL on every page" or "highlight paragraph 3", Claude's instructions are to carry it out without first proposing anything. A screenshot still has to follow as confirmation. This path differs from the AI-driven default workflow and is called manual mode in `/pdf-viewer:annotate`, a command of the PDF Viewer plugin in anthropics/knowledge-work-plugins.